**Q: My API wants its key in `X-Api-Key`, not `Authorization`. How do I fill in the network secret form for a Claude Code cloud environment?**

Leave **Secret type** on its default, **Bearer**, which suits a key sent in a request header. Under **Allowed websites**, list the API's hosts, such as `api.example.com`; a leading `*.` matches every subdomain.

The **Custom headers** row comes prefilled with `Authorization` as **Header name** and `Bearer` as **Prefix**. For a header that takes the bare value, like yours, change the name to `X-Api-Key`, clear the prefix, and paste the key as the **Value**. Anthropic's agent proxy then adds the key to requests for those hosts.

If you hold the Admin or User role on a Team or Enterprise plan, you'll see a shorter form with different fields and no wildcard.